An hour after his research helper stopped running, Omar thinks of a follow-up question about the caching libraries it compared. His habit is to start a new helper and re-explain everything from the beginning.

If he is still in the same session, he can skip that. Omar is using Claude Code's agent teams, where a lead session coordinates teammates, and his researcher is an in-process teammate, one viewed through the agent panel. When Claude messages an in-process teammate that is no longer running, Claude Code brings it back in the same session. The teammate gets any conversation saved for it, and the message becomes its next prompt. Omar asks Claude to send the researcher his question.

Exiting and resuming a session is a different case: agent teams are experimental (enabled with `CLAUDE_CODE_EXPERIMENTAL_AGENT_TEAMS=1`) and have known limitations around session resumption.